# Attributes on Claude Code telemetry: what is on and what is off

Claude Code can export OpenTelemetry metrics and events, and each one carries attributes: labeled values that describe where it came from. A family of environment variables named `OTEL_METRICS_INCLUDE_*` decides which of these attributes appear. They fall into two groups, depending on the default.

**Included unless turned off.** The account UUID and the session ID are both present in metric and event attributes from the start. `OTEL_METRICS_INCLUDE_ACCOUNT_UUID=false` removes the first, and `OTEL_METRICS_INCLUDE_SESSION_ID=false` removes the second. Keys defined in `OTEL_RESOURCE_ATTRIBUTES` are also on by default, since Claude Code attaches them to metric datapoint labels. Setting `OTEL_METRICS_INCLUDE_RESOURCE_ATTRIBUTES=false` keeps those keys off the labels.

**Excluded unless turned on.** The session entrypoint and the Claude Code version are absent until requested with `OTEL_METRICS_INCLUDE_ENTRYPOINT=true` and `OTEL_METRICS_INCLUDE_VERSION=true`. Repository information works the same way: `OTEL_METRICS_INCLUDE_REPOSITORY=true` tags metrics and events with `vcs.*` attributes that identify the repository of the session. That variable needs Claude Code v2.1.269 or later.

| Variable | Default | Value that changes it |
| :- | :- | :- |
| `OTEL_METRICS_INCLUDE_ACCOUNT_UUID` | included | `false` |
| `OTEL_METRICS_INCLUDE_SESSION_ID` | included | `false` |
| `OTEL_METRICS_INCLUDE_RESOURCE_ATTRIBUTES` | included | `false` |
| `OTEL_METRICS_INCLUDE_ENTRYPOINT` | excluded | `true` |
| `OTEL_METRICS_INCLUDE_VERSION` | excluded | `true` |
| `OTEL_METRICS_INCLUDE_REPOSITORY` | excluded | `true` |

Most of these variables affect both metrics and events despite the word `METRICS` in their names. The resource-attributes switch is described only in terms of metric datapoint labels.